# Time scope in the Claude API organization Analytics endpoints

The Claude API's organization Analytics endpoints report activity inside an organization. The endpoints covered here are read with GET requests under the path prefix `/v1/organizations/analytics/`, and they differ in two ways: the span of time they cover and the unit they report on.

Get Activity Summaries covers a date range. A call to GET `/v1/organizations/analytics/summaries` returns activity summaries for the organization as a whole across that range, and each per-day entry in the response is an `AnalyticsSingleDayActivitySummary` object.

List User Activity narrows the view to one day and changes the unit to the individual user. It is called with GET `/v1/organizations/analytics/users` and returns per-user activity for a given day, using cursor-based pagination.

Get Chat Project Usage has the same single-day scope and the same cursor-based pagination, but its unit is the chat project. Its path is nested more deeply than the others: GET `/v1/organizations/analytics/apps/chat/projects`.

Get Artifact Activity also reports on a given day. It returns artifact-creation activity broken out by MIME type, which is the label for an artifact's content format, such as `text/html`. The call is GET `/v1/organizations/analytics/artifacts`.

```
GET /v1/organizations/analytics/summaries            date range, organization-wide
GET /v1/organizations/analytics/users                given day, per user
GET /v1/organizations/analytics/apps/chat/projects   given day, per project
GET /v1/organizations/analytics/artifacts            given day, by MIME type
```

A question about the whole organization over a period of several days belongs to the summaries endpoint. A question about particular users, chat projects or artifact formats on one date belongs to one of the three daily endpoints.